# Design note: stream lifetime in a Java tool-using service

**Context.** The service uses the Java SDK's `BetaToolRunner`, the beta tool runner that executes tools for Claude and manages conversation state. We want each turn's response processed incrementally.

**Decision.** Iterate `runner.streaming()` instead of the runner itself. The call produces one `StreamResponse<BetaRawMessageStreamEvent>` per turn, and every one of them has to be closed after use. A `try (stream)` block inside the loop body closes each stream when its events have been consumed.

```java
AnthropicClient client = AnthropicOkHttpClient.fromEnv();

BetaToolRunner runner = client.beta()
    .messages()
    .toolRunner(MessageCreateParams.builder()
        .model(Model.CLAUDE_OPUS_5_6)
        .maxTokens(1024)
        .addUserMessage("What is 15 + 27?")
        .addTool(calculateSum)
        .build());

for (StreamResponse<BetaRawMessageStreamEvent> stream : runner.streaming()) {
    try (stream) {
        stream.stream().forEach(event -> IO.println("event: " + event));
    }
}
```

`calculateSum` is a tool defined elsewhere in the service. The `for` statement is the outer loop over API calls, and `stream.stream().forEach(...)` plays the part of the inner loop over events.

**Portability.** Sibling services could adopt the same design in Python, TypeScript, C#, Go or Ruby, since their tool runners stream too. The closest match is C#, where a runner from `client.Beta.Messages.ToolRunner(new MessageCreateParams {...}, [calculateSumTool])` exposes `runner.Streaming()`, a nested async sequence with an inner stream per API call that is read with two `await foreach` loops. A PHP port could use the runner but not its streaming, which is not currently available. A Rust port would need the manual tool-use loop, because that SDK ships no tool runner.